Reviewing a meeting transcript, looking up a contact or reading an entire email thread with its bodies and attachments are all jobs that Claude can do once it is connected to a user's mail workspace. Listing folders and browsing or searching emails belong to the same set. These read and search abilities come from the Spark plugin, available in the Claude marketplace.